A review of a portfolio company needs two inputs: the identity of the company and its financial data. One command in the private-equity plugin of Anthropic's GitHub repository anthropics/financial-services tells Claude how to get them:

```
If a company name or file is provided, use it. Otherwise ask the user for the portfolio company and financial data.
```

A user can therefore supply a name or a file up front, or supply nothing and be asked. The command with this rule is `portfolio`, whose argument hint is "[company name or path to financial package]".